**Nightly job, thousands of requests, some carrying a `status` field on their tool results. Every one of those shows `errored`. Is my payload malformed?**

Probably not. The Claude API's batch processing doesn't support async tools, and two things mark a batched request as unsupported: the wait tool in `tools`, or a `status` field on a `tool_result` block. A batch reports this by ending the request with an `errored` result, so the 400 error that async tool problems produce on a direct Messages API call never appears. Pull the affected requests out of the nightly job and send them outside a batch.